An infrastructure engineer, Dmitri, operates his company's own machines for running Claude Code jobs. Launches with very large system prompts have been failing, and he also maintains a wrapper script that adds extra instructions at startup.

Claude Code 2.1.281 changed self-hosted runners to pass system prompts to Claude Code as private files instead of command-line text, so large prompts no longer fail the launch. The change comes with a required migration. Any wrapper or `command` hook that appends one of the inline flags must switch to the file version:

- `--system-prompt` becomes `--system-prompt-file`
- `--append-system-prompt` becomes `--append-system-prompt-file`

Because Dmitri's wrapper appends `--append-system-prompt`, he has to change it to use `--append-system-prompt-file` when his runners move to 2.1.281.